Reading a user's custom field values in Zoom's Marketplace APIs goes through one call, Get user's custom field values. Two classic OAuth scopes list that call as their only associated API, one plain and one with an admin suffix. The Zoom plugin in anthropics/knowledge-work-plugins gives their names as `marketplace_custom_fields:read` and `marketplace_custom_fields:read:admin`.